**Q: Loopback is open on my Windows srt install, so I assume a sandboxed command can also hit my server through the machine's LAN IP. It's the same computer, after all.**

That connection stays blocked. In Anthropic Sandbox Runtime (srt) on Windows (alpha), opening loopback with `network.allowLocalBinding` applies only to the loopback addresses, `127.0.0.0/8` and `::1`. Connections to any non-loopback address remain blocked, and the machine's own LAN address counts as one of those. There is also one exception inside loopback: port `1` stays blocked even when the mode is open, so that the sandbox can check its own fence, the network barrier around sandboxed commands.